**`capabilities.effort` in the Claude Models API**

`capabilities.effort` reports whether a model supports effort (reasoning_effort) and which effort levels are available for it. In the Claude Models API, the object has an overall `supported` boolean and one entry for each level: `low`, `medium`, `high`, `xhigh` and `max`. Every level entry holds its own `supported` boolean. The `xhigh` entry may also be null.

```json
"effort": {
  "high": { "supported": true },
  "low": { "supported": true },
  "max": { "supported": true }
}
```

The excerpt shows three of the level entries.